Plaintiffs get served too, with witness subpoenas and with third-party requests aimed at their own records. For that reason, a user whose practice profile lists plaintiff under `## Side` still receives the recipient's framing: respond, object, comply. Defense users, the typical case, find that framing already matches their default. When a particular matter has a different posture from the default, Claude is instructed to prompt for confirmation before going on. This handling of sides comes from `/subpoena-triage` in the litigation-legal plugin of Anthropic's claude-for-legal repository.